**Decision guide: keyword search or semantic search for RAG with the Claude API**

In retrieval-augmented generation (RAG), a document is split into chunks of text, and the pipeline must next work out which chunks bear most on the user's question. That task amounts to a search over all the chunks, and keyword-based search and semantic search are two ways to approach it.

**Keyword-based search** looks for exact word matches. Consider the question "How many bugs did engineers fix this year?" and a report that contains a medical chunk calling XDR-47 a "bug" and a software chunk about infection vectors. A word like "bug" can show up in a chunk whose subject has nothing to do with what the user means, and matching on words alone does not take that context into account.

**Semantic search** is the most common choice for finding relevant chunks. It uses text embeddings, which are numerical representations of meaning, to capture the meaning and context of the question and of every chunk. At its core is a comparison of embeddings that determines which chunks are most similar to the question.

Choose semantic search when relevance depends on what the user means and not on which exact words appear. That choice brings one dependency with it: the pipeline needs an embedding model, and Anthropic doesn't currently offer embedding generation. VoyageAI is the embedding provider recommended in the Claude Academy course "Building with the Claude API."